The expired cursor error of the Claude Platform Compliance API is a 400 `invalid_request_error` from the local session messages endpoint, which reads transcripts of sessions that run on users' machines. Its message reads:

```text
The page cursor has expired. Restart the walk without a page parameter; results will reflect the current retention boundary.
```

The fix is to request the transcript again from the start, leaving `page` out. That new walk (one pass through the pages) follows the retention boundary in effect when it starts. Messages that aged out of the retention period in the meantime are no longer returned.